A plugin package can match the general plugins reference and still be refused on the **Plugins** card in Claude for Government. A file type outside the accepted text formats triggers rejection no matter which folder holds it, and non-text content is allowed only for the optional `icon.png`. All remaining files must be UTF-8 text. These restrictions belong to the narrower plugin format that Claude for Government applies to uploads.